**Q: The beta namespace of the Anthropic C# SDK has a type called `ContentBlock`, so that must be what a beta response from Claude contains. Correct?**

It isn't. The blocks of a beta response are `BetaContentBlock`, and `BetaMessage.Content` is typed `IReadOnlyList<BetaContentBlock>`. The unprefixed `ContentBlock` in `Anthropic.Models.Beta.Messages` is a helper union, one of several types that keep a plain name there as of Anthropic 13.1.0. `Tool` is another such helper union, and `Speed`, `Display` and `Effort` also have no `Beta` in front. When iterating over a reply from `client.Beta.Messages.Create`, declare the prefixed type:

```csharp
foreach (BetaContentBlock block in resp.Content)
{
    if (block.TryPickToolUse(out BetaToolUseBlock? tu))
        Console.WriteLine(tu.Input["name"].GetString()!);
}
```